During code review at a bike-share startup, a draft script sends the request "Rebalance the downtown docks" on its first line and begins listening for the agent's activity several lines later. The reviewer asks which of the two belongs first.

A Claude Managed Agents client (beta, header `managed-agents-2026-04-01`) opens the session's event stream first and only then sends the user message. In the Python SDK, the send goes inside the `with` block, ahead of the loop, and the loop branches on `event.type`:

```python
with client.beta.sessions.events.stream(session_id) as stream:
    client.beta.sessions.events.send(
        session_id,
        events=[{"type": "user.message", "content": [{"type": "text", "text": "Rebalance the downtown docks."}]}],
    )
    for event in stream:
        match event.type:
            case "session.status_idle":
                if event.stop_reason.type != "requires_action":
                    break
            case "session.status_terminated":
                break
```

Further cases, such as `agent.message` for replies and `agent.custom_tool_use` for tool calls, join the same `match`.